The configured `system` field of a session in Claude Managed Agents (beta) is locked when the session is created and remains unchanged until the session ends. The same holds for the model configuration, including any `inference_geo` pin inside it. A session that needs a `model`, `system` or `skills` value other than its agent's has to receive that value at creation, through the `agent_with_overrides` form of the `agent` field. In the Python SDK:

```python
session = client.beta.sessions.create(
    agent={
        "type": "agent_with_overrides",
        "id": agent.id,
        "model": "claude-opus-5-6",
        "system": None,
    },
    environment_id=environment_id,
)
```

This session runs on `claude-opus-5-6` with a cleared system prompt for its whole lifetime.